**Six questions before any screen runs**

Before screening stocks, Claude is instructed to learn what the user is after. Should the ideas be long, short or both? Is the market cap large, mid, small or micro? Does the search cover one sector or cut across sectors? Which style fits: value, growth, quality, special situation or event-driven? Is the geography US, international or global? Finally, is there a theme, for example aging demographics, reshoring or AI? These six parameters make up the first step of the idea-generation skill in the anthropics/financial-services repository.